Thirty days after creation, the cloud sandbox behind a Claude conversation expires; the period counts from when the environment was created. Before then, a few minutes of idleness causes the machine to stop, with its disk kept as an encrypted snapshot. The machine belongs to a single conversation, is managed by Anthropic, and is provided to conversations whose longer tasks need an isolated environment. This lifecycle applies to the new unified Claude experience for Enterprise organizations, called Chat and Cowork unified in admin settings.